**Worked example: one session, traced through cma-dispatcher's verbs**

This example follows a Claude Managed Agents (CMA) session under `cma-dispatcher` with `-claim-mode sandbox_claim`, in which each session is represented in Kubernetes by a SandboxClaim. Each stage shows the permission it relies on.

**The pod runs.** The dispatcher hands the session's work to a sandbox pod, whose `worker` container runs it. For pods, which live in the core API group written `""`, the namespaced Role allows get, list and watch. The dispatcher has no verb that writes to them.

**The worker exits.** The dispatcher sees the exit through `watch` on `pods`.

**The sandbox is suspended.** Suspension is a `patch` on `sandboxes`. The claim path runs on `v1beta1`, where the field is `spec.operatingMode` and the value is `Suspended`. On `v1alpha1`, which only the direct path (`-claim-mode direct`) can use, the field is `spec.replicas`, with `0` for suspended and `1` for running.

**More work arrives for the session.** A handoff that resumes a suspended sandbox first stamps the `anthropic.com/last-active` annotation. That annotation is the reason the dispatcher holds `patch` on the session handle, which is the SandboxClaim here and would be the Sandbox itself on the direct path.

**The sandbox resumes.** The same `patch` verb on `sandboxes` that suspended it brings it back, with `spec.operatingMode` set to `Running`.

On the claim path, then, `patch` appears on two resources for two jobs: on `sandboxclaims` it keeps the last-active annotation current, and on `sandboxes` it suspends and resumes.